`*anthropic.Error` is the error type that the Claude API Go SDK returns whenever a request gets a non-2xx HTTP response. It is a single type shared by every status code: a 400, a 404, a 429 and a 500 all come back as `*anthropic.Error`. The Go SDK has no distinct class per status in the way that the Python SDK has `NotFoundError` and `RateLimitError`, so Go code tells failures apart by inspecting the error value, for example its `StatusCode` field.